A staffing agency's placement assistant assembles its attached instruction folders by merging two unordered collections, one per department. The folders are the same on every call, yet their sequence shifts, and the developer wants prompt caching on the Claude API to work as well as it can.

Those folders are Agent Skills, passed in the `container` parameter of a Messages API request. Skills are rendered into the system prompt in a fixed order, which means an identical list gives an identical cacheable prefix. Caching performs best when both the membership and the order of the list stay the same from request to request. In Python, one shared constant replaces the merge:

```python
SKILLS = [
    {"type": "anthropic", "skill_id": "xlsx", "version": "latest"},
    {"type": "anthropic", "skill_id": "pptx", "version": "latest"},
]
container = {"skills": SKILLS}
```

Each request also needs the code execution tool in `tools`.